The Android "Common Issues" page is a troubleshooting file in the meeting-sdk skill of the partner-built Zoom plugin for Claude, which lives in the GitHub repository anthropics/knowledge-work-plugins. Its path is `partner-built/zoom-plugin/skills/meeting-sdk/android/troubleshooting/common-issues.md`. The page addresses four problems with the Zoom Meeting SDK on Android: initialization succeeds but the join fails immediately, an integration works in the sample but fails in the app, a custom UI is unstable, and version drift causes breakage. Each problem comes with three checks.